The `limit` value in a Claude for Government Analytics API request got a new default in release 2026.12.02.1. That release changed the API's default page size, so that a request sent without `limit` received up to 1,000 rows a page. Before the change, the same request received pages of 20 rows.